**Claude called my client tool and `web_search` in one turn. Can my reply include a short note with the result?**

*When I try, the Claude API says `was found without a corresponding ... block`. The previous `stop_reason` was `tool_use`.*

Leave the note out. The `server_tool_use` block for `web_search` has no result block yet, so that server tool is still waiting to run, and content after your `tool_result` blocks keeps it from running. Send a user message with only the `tool_result` blocks, one for each client `tool_use` block.

This diagnosis holds when the error doesn't report a missing tool. If it ends with ``but no `<name>` tool was provided`` or `is not available after the last message`, the request stopped defining the tool, and you need to resend the same `tools` array.